**Q: I've used ubersuggest.com for years. With the Claude plugin, I assume I still export a report from the dashboard and paste it into the chat, right?**

No, the export step isn't part of it. According to its Claude marketplace listing, the Ubersuggest plugin brings SEO (search engine optimization) research directly into Claude. You ask a question in plain language, and the answer uses real search data from the same dataset that powers ubersuggest.com. The listing's own phrase for this is "no dashboards, no exports." You could, for example, ask in an ordinary sentence for the search volume of a keyword or the top pages of a domain. You do need to connect your Ubersuggest account first.